Broad availability and HIPAA eligibility are separate questions for Claude Platform features. Claude's sandbox for analyzing data, performing calculations and generating files is offered through the Messages API on all models, yet it is not HIPAA eligible. Anyone recording data handling statuses per endpoint would enter "Not eligible" in the HIPAA column for `/v1/messages` with the `code_execution` tool, known in full as the code execution tool.